Tasked with tallying side effects for a vaccine study, a drug safety specialist needs to know which participants go into her counts. Should people who enrolled but never received a shot be included? The protocol should already say, if it follows `FDA-Clinical-Protocol-Template.md`, the Phase 2 and 3 trial template in the clinical-trial-protocol skill of Anthropic's anthropics/healthcare repository.

Among the analysis datasets that Section 9.3 (Populations for Analyses) suggests is the Safety Analysis Dataset. It defines the subset of participants for whom safety analyses will be conducted. The template's example is participants who took at least one dose of study intervention, a term it uses for the drug, biologic or device being studied. If her study adopts that example, people who never received a dose are left out of her safety analyses. The example can be tailored, so she checks the exact wording her protocol uses.